Yuki's panel in Claude Code has a button that bumps a number. Her callback changes the variable, but she hasn't written anything that makes the screen show the new value.

Interactive drawing in a Claude Code mod always follows one render cycle. A callback such as `onPress` changes state and calls `$.ui.invalidate('ui.render')`. Claude Code then runs the `ui.render` hook again, and the hook builds a fresh tree from the new state. Yuki adds the missing call inside her hook:

```javascript
const { Box, Text, Button } = $.ui.resolve(e)
const redraw = () => $.ui.invalidate('ui.render')
return Box({
  flexDirection: 'row',
  columnGap: 2,
  children: [
    Button({ key: 'more', label: 'Add one', onPress: () => { count += 1; redraw() } }),
    Text({ children: ['Count: ' + count] }),
  ],
})
```

Because `count` is a module-level variable, each run of the hook reads its latest value and the displayed number follows.